**Q: Writing my first handler for streamed Claude Messages API responses. My app uses tools and extended thinking. Can I just append everything that arrives to the chat bubble?**

Don't assume that everything in the stream is reply text. A streamed Messages API response is delivered incrementally over server-sent events, and its deltas (the incremental pieces of the response) cover three kinds of content: text, tool use, and extended thinking. Because your app uses both tools and extended thinking, plan for a handler that can receive all three and decides what to do with each, instead of one that treats the stream as plain text only. Streaming lets you process Claude's output as it arrives, so the interface can update before the full response is complete.